# Code review: a nightly Claude Code job for a plugin repository

The pull request sets up an overnight Agent SDK run that uses unattended retry mode, then validates the team's plugin. Its environment block:

```bash
export BASH_DEFAULT_BACKGROUND_TIMEOUT_MS="$BACKGROUND_LIMIT"
export CLAUDE_CODE_RETRY_WATCHDOG_MAX_SUBAGENT_MODEL_LIMIT_WAIT_MS="$SUBAGENT_WAIT_LIMIT"
```

**Comment 1, on versions.** Both variables were added in Claude Code 2.1.336 on December 3, 2026. Please print `claude --version` in the job log so we can confirm the runner has that release.

**Comment 2, on the first export.** The description says this fixes "all command timeouts". It doesn't. The variable lengthens the default time limit for shell commands that run in the background, in Agent SDK and cloud sessions. Commands in the foreground keep their existing timeouts, so reword the description.

**Comment 3, on the second export.** This is a good addition. Without it, a subagent in unattended retry mode that meets a usage limit sleeps until the limit resets; the variable lets the mode end that wait. Note in the README that it covers some usage limits and not every one.

**Comment 4, on the validation step.** The job runs `claude plugin validate` without `--strict`, and the plugin keeps two helper scripts in its `bin/` folder. claude.ai refuses a plugin with files in `bin/`. Since 2.1.336, validation prints a warning for that case, and only `--strict` turns it into a failure. Because we intend to use this plugin on claude.ai, add `--strict` and move the files out of `bin/` before merging.